An organization on Claude Platform (Claude Console) has no access to the Claude API endpoint that deletes a Plugin's installation setting, and neither does an organization with HIPAA readiness enabled. Access is limited to Claude Enterprise organizations. The limit is not particular to one call: it applies to the whole Plugins API, of which Remove Plugin Installation Setting is one endpoint.